**Q: Claude Code complained about an image in my chat. I figured my connection dropped during the upload. Is that right?**

Claude Code doesn't categorize it that way. Image problems are reported as request errors, which are a separate group from network errors. Two messages you might have seen are:

- `Image was too large`
- `API Error: an image in the conversation could not be processed and was removed`

The first points to the size of the image. The second says that one of the conversation's images could not be processed and was taken out as a result. When looking either one up, go to request errors. The messages apply across the Claude Code CLI, the Desktop app and cloud sessions.